The properties of `runner-scaffold.mjs` carry over when a Claude API skill eval runner is written in the project's own language because `node` and `bun` are both missing. Six of them are kept: the `--variant`, `--model` and `--reps` flags, rep-aware filenames with resume, backoff, a per-case wall-clock ceiling, a failure sidecar, and the harness-integrity gate. The gate refuses to run a changed harness until the user re-approves it.